Mei runs incident response. A customer's proposed agreement would require her team to report a security incident within a very tight window, and she doubts they would even understand the incident by then.

Her concern matches a warning in the dpa-review skill, part of the privacy-legal plugin in Anthropic's claude-for-legal repository. In its processor-side review of a customer's Data Processing Agreement (DPA), the skill says an aggressive breach notification window often demands notice before the processor knows what happened. It gives Claude three steps. Claude is to research the regulatory floor, meaning the minimum that any DPA has to clear, for each applicable regime. It is to cite primary sources for that floor. Then it compares the floor to the team's playbook position. The result is a draft that an attorney reviews and verifies.